Estimated spend on the Claude for Government Analytics page, a figure shown in the Self-managed tiers view, includes input that was stored or reused through prompt caching. The input tokens figure on the same page leaves that input out. Because of this difference, token counts taken alone understate what the usage cost.